Ordinary upkeep of an MCP tunnel in Claude Enterprise, such as setting reminders or reading certificate dates, waits when one particular event occurs. Even the owner of a research preview tunnel, who would otherwise begin with the upgrade guidance, sets that aside. The event is a leaked credential, and the first step is always to respond to the leak.